Diego maintains a logistics chatbot, and his logging code assumes that every reply is one piece of text. After he turned on reasoning and lookups, the logger started failing on replies that held other kinds of content.

With extended thinking and tools, a Claude API response from Claude Sonnet 5.5 (`claude-sonnet-5-5`) holds a list of typed blocks in `response.content`. In the Anthropic Python SDK, the code loops over them and branches on `block.type`:

```python
print(response.id, response.stop_reason, response.model)
for block in response.content:
    if block.type == "thinking":
        print(block.thinking[:150], block.signature)
    elif block.type == "text":
        print(block.text)
    elif block.type == "tool_use":
        print(block.name, block.input, block.id)
```

A `thinking` block carries the reasoning and its signature, a `text` block carries prose, and a `tool_use` block carries a tool request's name, arguments and ID. On Claude Sonnet 5.5, the thinking text is empty unless the request sets `thinking={"type": "adaptive", "display": "summarized"}`, because `display` defaults to `"omitted"`.